**Hostile repositories and scan results**

A hostile repository is able to influence a scan without the scanning plugin trying to prevent it, and problems that flow from such a repository fall outside the scope of security reports about the plugin. Both points follow from a single assumption, that the code being scanned is trusted. This assumption is the trust model set out in the security policy of the Claude Security plugin, which runs vulnerability scans inside Claude Code.